**Which URL and credentials update an external key?**

Update External Key, the Claude API's beta endpoint for partially editing an organization's CMEK (customer-managed encryption key) config, is reached in three ways. Each call ends in `/v1/organizations/external_keys/` plus the single path parameter `external_key_id` (a string, maximum length 2048), and each sets the optional `anthropic-version` header. The host and the authentication differ. Replace `{}` with the fields to change.

**Calling the Claude API directly?** Use `api.anthropic.com` with your API key as a bearer token.

```bash
curl https://api.anthropic.com/v1/organizations/external_keys/$EXTERNAL_KEY_ID \
    -H 'Content-Type: application/json' \
    -H 'anthropic-version: 2026-10-21' \
    -H "Authorization: Bearer $ANTHROPIC_API_KEY" \
    -d '{}'
```

**Working on Claude Platform on AWS?** Use the regional `aws-external-anthropic` host, sign the request with SigV4 using AWS credentials, and add the session token and workspace ID headers.

```bash
curl https://aws-external-anthropic.$AWS_REGION.api.aws/v1/organizations/external_keys/$EXTERNAL_KEY_ID \
    -H 'Content-Type: application/json' \
    -H 'anthropic-version: 2026-10-21' \
    --aws-sigv4 "aws:amz:$AWS_REGION:aws-external-anthropic" \
    --user "$AWS_ACCESS_KEY_ID:$AWS_SECRET_ACCESS_KEY" \
    -H "x-amz-security-token: $AWS_SESSION_TOKEN" \
    -H "anthropic-workspace-id: $ANTHROPIC_AWS_WORKSPACE_ID" \
    -d '{}'
```

**Working on Google Cloud (Anthropic managed)?** Use `claude.googleapis.com`, put your project in the path under `locations/global/claudeOrganization/invoke`, and get the bearer token from `gcloud`.

```bash
curl https://claude.googleapis.com/v1/projects/$ANTHROPIC_GOOGLE_CLOUD_PROJECT/locations/global/claudeOrganization/invoke/v1/organizations/external_keys/$EXTERNAL_KEY_ID \
    -H 'Content-Type: application/json' \
    -H 'anthropic-version: 2026-10-21' \
    -H "Authorization: Bearer $(gcloud auth application-default print-access-token)" \
    -d '{}'
```

Of the three calls, only the AWS one puts a region in the hostname and sends `anthropic-workspace-id`, and only the Google Cloud one puts a project in the URL. The direct call and the Google Cloud call both use `Authorization: Bearer`, with an API key in one case and an application-default access token in the other.